**`name`, `base`, and `overrides` in a Claude Code plugin theme**

A Claude Code plugin theme file has a `name`, which labels it in `/theme`, a `base`, which picks the preset to start from, and `overrides`, which changes individual colors. This example is saved as `themes/dracula.json`:

```json
{
  "name": "Dracula",
  "base": "dark",
  "overrides": {
    "claude": "#bd93f9",
    "error": "#ff5555"
  }
}
```

It starts from the dark preset and recolors two things, the prompt accent and the error text.